Marguerite administers Slack for a publishing group. She is tracing why Claude Tag treats guests a certain way in an editorial channel, and she suspects the rule comes from the channel as it is set up under another workspace. She wants Slack's identifiers for it so she can go and look.

The place to check is the `slack_grid_channel` level in the `anthropic_beta_claude_tag_slack_channel` resource of the public beta Anthropic Terraform provider. The resource's read-only `sources` attribute gives the settings level each setting comes from. Under `sources.enabled`, `sources.environment_id` and `sources.guest_policy`, `slack_grid_channel` has a read-only nested attribute called `slack`, which holds Slack's own identifiers for the channel under that other workspace.

```
sources.enabled.slack_grid_channel.slack
sources.environment_id.slack_grid_channel.slack
sources.guest_policy.slack_grid_channel.slack
```

Since `guest_policy` controls what Claude does while a Slack guest is in a channel, Marguerite reads the third path.